**I got `stop_reason: "tool_use"` back from the Claude API. Did something go wrong, or was the reply cut short?**

Nothing failed. That value means Claude has determined that a tool call is needed, and the response contains a `tool_use` content block with the tool name, an `id` and the `input`. The next move is yours: run the tool, send the result back, and call the API again.

The follow-up response may ask for another tool, so a hand-written agentic loop uses this field as its condition. The Python outline looks like this:

```python
while response.stop_reason == "tool_use":
    # run each requested tool and append the messages here
    response = client.messages.create(
        model="claude-opus-5-6",
        max_tokens=1024,
        tools=tools,
        messages=messages,
    )
```

Once any other value comes back, the loop exits and you read the final text.